Claude Platform on AWS gives its organizations access to the Compliance API's Activity Feed and to the Safety Cases API through the platform's base URL and credentials. An organization on this platform does not create a Compliance Access Key or an Admin API key for the purpose. That differs from key-holding organizations, which send requests to `https://api.anthropic.com` with the key in the `x-api-key` header.